**Is there a pattern to adding versus listing secrets in the Managed Agents API? I keep having to look up the URLs.**

Yes: the path stays the same and the HTTP method decides. On a collection path, `POST` creates and `GET` lists. Claude Managed Agents has two such paths for secrets, one for vaults (the containers) and one for the credentials (individual secrets) in a given vault:

```
POST /v1/vaults                          CreateVault
GET  /v1/vaults                          ListVaults
POST /v1/vaults/{vault_id}/credentials   CreateCredential
GET  /v1/vaults/{vault_id}/credentials   ListCredentials
```

The credential pair works on a single vault, so you need that vault's ID first. Send `anthropic-beta: managed-agents-2026-04-01` on raw requests, since Managed Agents is in beta.